**How to take a campaign from goals to audience with the Intuit Mailchimp plugin**

These steps follow the workflow that the Claude marketplace listing describes for Intuit Mailchimp, a plugin for creating marketing campaigns.

1. **Add the plugin.** Its page in the Claude marketplace, at https://claude.com/marketplace/plugins/intuit-mailchimp, has an "Add to Claude" link that opens in a new tab.

2. **State your business goals.** The goals are what the user supplies. The listing's wording is "Provide your business goals, and we'll generate a data-backed omnichannel strategy with ready-to-use layouts".

3. **Receive the strategy and layouts.** An omnichannel strategy is one that covers several marketing channels. By the listing's account, it arrives in seconds and comes with layouts as well as text, which the listing says ensures brand consistency while saving hours of manual work.

4. **Set up a Mailchimp account for sending.** There are two routes. A user can connect a Mailchimp account, or create one.

5. **Import the assets and send.** With the account in place, the user imports the campaign assets and reaches their audience.

The listing introduces the account step with the question "Ready to send?", so it ties the Mailchimp account to the point at which a generated campaign is to be delivered.